Whether a designed binder's developability numbers look good or bad is meant to be judged against reference proteins or controls, not against a threshold made up for the occasion. Claude is told to report the values themselves, make that comparison, and avoid inventing pass/fail cut-offs. The guidance opens the developability checks reference of Binder Gauntlet, the de novo miniprotein binder skill in Anthropic's anthropics/life-sciences GitHub repository.